**Resuming a saved conversation that had a build in flight**

*Our worker got redeployed while a build tool was running. We use async tools on the Claude Messages API with `claude-opus-5-6`, and the last result for that call had `status: "running"`. If we reload the conversation tomorrow, is that a problem?*

Stopping mid-call is allowed, because the API never requires a running call to end. The trouble comes when you send the conversation again. The API reads a call's state only from the conversation, so the build still looks `running`, and Claude might wait for a result that never arrives.

If the build survived the redeploy and you can still send its real outcome, send that. Otherwise, end the call with a `failed` `tool_result` before you reuse the conversation.